Sometimes a developer building a server for Claude wants to supply an interaction defined in advance for a particular task, which is neither an action like search nor a piece of data like a file. The Model Context Protocol (MCP), the open standard behind Claude's connectors, provides a capability type for this case. Such predefined interactions are called prompts, and they sit beside tools and resources.